**Questions and answers: do Zoom scope verbs match their endpoints?**

The answers follow `granular-scopes.md`, the endpoint-to-scope table in the Zoom plugin of Anthropic's knowledge-work-plugins repository. Here "verb" means the second part of a granular OAuth scope string, such as `read`, `write`, `update` or `delete`.

**Where do the verbs match cleanly?** Contact Center variables are a clear case. Create, get, update and delete map to `contact_center:write:variable:admin`, `contact_center:read:variable:admin`, `contact_center:update:variable:admin` and `contact_center:delete:variable:admin`. Variable groups repeat the four verbs with `variable_group` in place of `variable`. Lists use `contact_center:read:list_variables:admin` and `contact_center:read:list_variable_groups:admin`.

**What about variable logs?** One log is fetched with `contact_center:read:variable_log:admin`, logs are listed with `contact_center:read:list_variable_logs:admin`, and a log is removed with `contact_center:delete:variable_log:admin`.

**Does deleting always use `delete`?** It does not. Deleting a Zoom Marketplace app is listed under `marketplace:write:app` and `marketplace:write:app:admin`. Creating apps lists those two plus `marketplace:write:app:master`, and enabling or disabling a user's app subscription uses `marketplace:write:app:admin`.

**Does updating always use `update`?** Marketplace is mixed on this point. Updating an app's request status uses `marketplace:update:app_request:admin`, but updating the app pre-approval setting uses `marketplace:write:app_pre_approve:admin`.

**Which other scopes concern app requests?** Adding app allow requests for users is mapped to `marketplace:write:app_request:admin`. An app's user requests are read with `marketplace:read:app_request:admin`, while a user's app requests are read with `marketplace:read:list_user_app_requests` or `marketplace:read:list_user_app_requests:admin`.